**One setting, one wrong line in the team FAQ**

"Nothing we enter is kept," reads the internal FAQ at a company that programs warehouse picking robots. The author was thinking of zero data retention (ZDR) for Claude Code, which the organization has. A developer who just marked a security check in claude.ai asks whether the line covers that entry.

It does not. The entry is an attestation on the Security posture page, recording how the organization stands on a security control. Under ZDR for Claude Code, Anthropic stores both its fields (control, value, time, account) and its comment, the written answer saved with it.

ZDR does not shorten the storage period either, and the same is true of customer-managed encryption keys (CMEK) and a HIPAA-ready Enterprise plan. The FAQ should say that attestations stay until someone clears them or Anthropic deletes them along with the organization.